A developer on a help-desk product hears that the link to Claude will only ever dial out of the company network. He concludes that his internal knowledge-base MCP server could never receive a call, and starts designing a polling loop.

The loop is unnecessary. For MCP tunnels on Claude Platform (research preview), "outbound-only" describes the connection, not the requests carried over it, and the two point in opposite directions.

The connection goes outward: cloudflared, the connector inside his network, dials the tunnel edge, a set of Cloudflare servers. The firewall sees only egress on port 7844, and no inbound port is opened. The requests come inward: once the connection is established, MCP requests travel from Anthropic toward his network over it and arrive at the knowledge-base server.